**Finding feeds to add to a regulatory watchlist**

When a user of the regulatory-legal plugin in Anthropic's claude-for-legal repository sets up new feeds, or when their watchlist of regulators is thinly covered, a curated list of candidates is available. It spans secondary and aggregator outlets, international bodies, the EU and UK, US states and the US federal level, with entries in RSS, JSON and HTML form. The list ships inside the `reg-feed-watcher` skill's directory as `references/source-catalog.md`.